**I'm handing my laptop back to IT. I ran `ant auth logout`, so everything from the `ant` CLI is wiped, right?**

Not everything. `ant auth logout` removes the stored credentials of one profile, the active one (a profile is the name under which the CLI stores a sign-in). That profile still keeps its Claude Console organization and workspace, and the command doesn't clear your other profiles.

For a full cleanup, add `--all`:

```bash
ant auth logout --all
```

This revokes the tokens on the server and removes every profile and credential, including the organization and workspace settings. Use the plain form when you plan to sign in again to the same organization and workspace.